The Kiteworks MCP Server, a Claude marketplace plugin that links AI assistants to a Kiteworks instance through the Model Context Protocol (MCP), lists File Management among its key features. Seven file actions fall under that heading: upload, download, read contents, create from content, rename, move, and delete. An assistant connected through the server can carry out each of them on files in Kiteworks.